# Which protocol era do I need for Tasks and Events in the MCP Inspector?

The MCP Inspector sets a protocol era per server: `legacy` (the default), `auto` or `modern`. Modern means MCP as of the 2026-07-28 revision, and legacy means anything before it. Some tabs and controls depend on the era that the connection negotiated, which appears as a badge on the Protocol tab's Messages header and in Connection Info.

**You want the Tasks tab.** No feature changes more between eras than tasks, and even the rule for showing the tab differs.

- Legacy connection: the server has to advertise `capabilities.tasks`.
- Modern connection: tasks are an extension, so the server has to advertise `io.modelcontextprotocol/tasks` (SEP-2663). The tab is not gated on `capabilities.tasks` here.

**You want the Run as task control.** It belongs to legacy connections. A modern connection has none, because the server directs task creation. For each request, the server chooses whether `tools/call` returns a `CreateTaskResult`. You can spot one by `resultType: "task"` in the Protocol and Network tabs.

**You want to work with events.** Connect on the modern era, since the Events extension (`io.modelcontextprotocol/events`, SEP-3415) exists nowhere else. The server must also advertise the extension. With both conditions met, each client offers its own access:

| Client | Events support |
| - | - |
| Web client | **Events** tab, which lists event types and subscribes by poll, push or webhook |
| TUI | Events pane |
| CLI and mcpdo | `events/*` methods |

**Your server declares Events but the tab is missing.** Check the negotiated era. Over a legacy connection the Inspector hides the Events tab and sends no `events/*` request, and declaring the extension in `initialize` does not change that.